**Q: I like the clean look of the Claude for Manufacturing reports. I run quality at our plant, so will my 8Ds and quotes come out in that design as well?**

They won't. The Claude for Manufacturing artifact style forbids applying the house look to a controlled document, meaning one with a plant-specific or customer-specific shape. An NCR, an 8D, a quote or a supplier RFQ package uses the plant's or the customer's template. Those shapes are captured during the plugin's `onboarding` skill. The style guide's reasoning is that a quality manager's 8D goes to a customer against a contractual format, so house styling it "would be wrong, not nicer." The house look is for reports, dashboards and ranked analyses.